# Code Mode in Claude Code: one script instead of a chain of tool calls

Claude Code normally works through tools one request at a time. Claude asks for a tool call such as Bash, Read, or Edit, reads the result, and then decides what to do next. Code Mode is an experimental alternative to that loop. With it on, Claude writes a piece of JavaScript that makes several tool calls in one step, and Claude Code runs that code in your session. The feature works with Claude Opus 5.5, Sonnet 5.5, Haiku 5.5, Fable 5.2, and later models.

Your side of the conversation stays the same. You describe the task in a prompt, and Claude writes the JavaScript that carries it out. A single piece of code can do three useful things:

- Run commands in parallel.
- Use the result of one call in the next call.
- Return the part of the output that Claude needs to read.

These abilities explain which work fits the feature. Code Mode is worth trying on tasks that take many related tool calls. One case is a change that repeats across many files. Another is a search whose results need filtering before Claude reads them. A third is a set of independent commands that can run at the same time.

Code Mode is off by default, so a new installation uses the ordinary tool loop until someone turns the feature on. Because it is experimental, it may change or be removed in any release of Claude Code. To share feedback on it, run `/feedback`.